**Q: Do I need to strip my `localhost` callback out before publishing? And can client auth wait until after launch?**

Keep the callback, but client authentication can't wait: you can't publish a Linked billing app (Claude Platform OAuth beta) until it's set up. As for redirect URIs, the general rule is that each one is on the homepage's hostname, without a leading `www.`, or on a subdomain of it. Local URIs on `localhost`, `127.0.0.1`, or `[::1]` are exempt, so yours can stay. A second exemption covers domains that your organization has already proven. When those cover the homepage and every non-local redirect URI, the redirect URIs don't have to be on the homepage's domain.